**License of the `ant` CLI**

`ant`, the official Claude Platform CLI in the `anthropics/anthropic-cli` repository, is licensed under the Apache License, Version 2.0. The project previously used the MIT License, and two things remain under MIT: versions released before the license change, and third-party contributions that were merged before that change.